An opt-in fetch mode for non-local `$ref`s is an optional (MAY) feature for Model Context Protocol (MCP) 2026-07-28 implementations. `$ref` is the JSON Schema keyword that refers to another schema, and this mode lets an implementation retrieve referenced schemas that are not local. It MUST be disabled by default. The mode SHOULD enforce an allowlist of hosts, or at minimum reject loopback, link-local and private network addresses. It SHOULD also apply timeouts and size limits and log the URIs that it dereferences.